The review-reputation skill in Anthropic's Small Business plugin has a short rule for win-backs, its term for outreach to customers who have stopped ordering: "Stop after one." It says that a second and third attempt to someone who has not replied damages the brand and, in the case of email, damages deliverability for everyone else. The advice is to send one good message and then leave the person alone.